Every tool call matched by a hook may be refused in Claude Desktop on 3P on Windows when two things coincide: Git for Windows is missing, and the hook is a `PreToolUse` or `PermissionRequest` hook meant for Bash. Quick edits are unsafe here. With just `"shell": "powershell"` or just `"onFailure": "continue"` added, the calls either remain blocked or proceed unchecked by the hook. The sign of this problem in Claude Code is an error such as `blocking because Git Bash wasn't found`.